**Citing back to the document**

Citing back to the document is one of the basic techniques for reducing hallucinations (answers the document doesn't back up) in Claude Academy's Introduction to Evals course. It happens after the model has answered. The model finds a quote that supports each claim and takes back any claim it can't support. A person can then check every claim that's left. It differs from quote-before-answering, where the supporting sentence is pulled out ahead of the answer.